`Could not read the repository git config to neutralize filter drivers` is an error that Claude Code can report while creating a worktree, a separate git working directory for a session. It means Claude Code was unable to read the repository's `.git/config`. The file's permissions are one possible cause. Fix whatever blocks reading the file, then retry the worktree creation.